**"The calculator cannot size non-inferiority trials because it takes no non-inferiority margin."**

That sentence is what a user should see when the trial being drafted aims to show that an intervention is not worse than control. It fills the `[error message]` slot of the warning normally shown when a sample size calculation fails. Alongside the warning, Claude is directed to take the fallback path written for a failed calculator run, using enrollment numbers from similar trials. Both instructions belong to Step 4 of the clinical-trial-protocol skill, published in the anthropics/life-sciences GitHub repository.